# Troubleshooting: a Claude Code `PreToolUse` hook didn't stop a command

A `PreToolUse` command hook runs a script before a tool call executes and can deny it. When a command you expected to be blocked goes ahead, check these causes.

**The handler never spawned.** An `if` field filters more narrowly than the group's matcher. With `"if": "Bash(rm *)"`, only Bash subcommands matching `rm *` start the script; `npm test`, for example, skips it, which saves the cost of spawning a process. Removing `if` makes the handler run whenever its group matches.

**The script ran and said nothing.** Exit code 0 with empty output means the hook has no decision. The call then moves on to the normal permission flow. That silence is not a denial, and it is not an approval either.

**The script isn't executable (macOS/Linux).** From the project directory, run:

```bash
chmod +x .claude/hooks/block-rm.sh
```

If the Bash script parses its JSON input with `jq`, also confirm that `jq` is installed and on the `PATH`.

**PowerShell won't run the file (Windows).** Check that the handler launches the script this way:

```json
{
  "type": "command",
  "if": "PowerShell(Remove-Item *)",
  "command": "powershell.exe",
  "args": ["-NoProfile", "-ExecutionPolicy", "Bypass", "-File", "${CLAUDE_PROJECT_DIR}/.claude/hooks/block-rm.ps1"]
}
```

`-ExecutionPolicy Bypass` allows the local file to run, but Group Policy can still block it. `-NoProfile` is there for speed: it skips your PowerShell profile.

**You want a denial when the script can't run.** Set `onFailure` to `"block"` on the handler. A setup with one handler for the Bash tool and another for the PowerShell tool needs that setting on each of them.